Accept Edits mode in Claude Code was improved in version 2.1.97 (April 8, 2026) to auto-approve filesystem commands that start with a safe environment variable or a process wrapper. Two examples came with the change, the first prefixed by an environment variable and the second by a wrapper:

```
LANG=C rm foo
timeout 5 mkdir out
```

Version 2.1.98 (April 9, 2026) listed the improvement as well.